A family office investor is looking at a business in an industry he barely knows. He has booked a call with an outside specialist and wants to use it well.

This is an expert network call, and the `dd-meeting-prep` skill in the private-equity plugin of Anthropic's anthropics/financial-services repository suggests five questions for it:

- "How do you view [company]'s positioning in the market?"
- "What are the secular trends driving this space?"
- "Who are the strongest competitors and why?"
- "What risks should an investor be aware of?"
- "If you were buying this business, what would you diligence most carefully?"

Secular trends are long-running shifts in an industry. The first three questions cover the company, its market and its rivals. The last two ask the expert to look at the business from the position of an investor or buyer.